**My chat history is getting long. Can I ask the API to boil it down so I can carry on from a summary?**

Yes. Set the `compaction` parameter on beta `POST /v1/messages`, along with the conversation in `messages`:

```json
{"compaction": {"type": "summarize"}}
```

This turns the call into a compaction request. The conversation in `messages` is summarized, and the response holds only the resulting `compaction` block, with `stop_reason` `"compaction"`. You do not get an ordinary reply from that call.

In later requests, send that block first in `messages`, in place of the messages it summarizes. One restriction applies: `compaction` cannot be combined with the `context_management` parameter, so leave `context_management` out of a compaction request.